**Questions and answers: interfaces for Claude Managed Agents memory stores**

*Memory stores are a public beta feature of Claude Managed Agents. A store holds small text files, called memories, that remain available across sessions.*

**Can I manage a store from a terminal?**
Yes. The `ant` CLI covers memory stores through commands that begin with `ant beta:memory-stores`.

**Which base path do I call if I use plain HTTP?**
Use `/v1/memory_stores`, with the `agent-memory-2026-07-22` beta header. A `POST` to that path itself creates a store.

**How is a store archived over HTTP?**
Send `POST /v1/memory_stores/{memory_store_id}/archive`. There is no unarchive operation.

**Where are the memories inside a store?**
`GET /v1/memory_stores/{memory_store_id}/memories` lists them. An individual memory is changed through `POST /v1/memory_stores/{memory_store_id}/memories/{memory_id}`, which addresses it by ID.

**Does retrieving a memory show what it used to say?**
No. `memories.retrieve` returns the current head every time. Past states are memory versions, and `GET /v1/memory_stores/{memory_store_id}/memory_versions` lists them. In the Python SDK the same history is under `client.beta.memory_stores.memory_versions`:

```python
for v in client.beta.memory_stores.memory_versions.list(store.id, memory_id=mem.id):
    print(f"{v.id}: {v.operation}")
```

**How do I tell who changed a memory?**
Look at `created_by` on the version. It is an actor object whose `type` takes one of three values: `session_actor`, `api_actor` or `user_actor`.

**Are edits made by the agent itself tracked?**
They are. When the agent writes to the directory where the store is mounted in its session container, a version is created with the `operation` value `"modified"`.